The write tools of Claude's Microsoft 365 connector let Claude send email, manage drafts and calendar events, create and update files, and send Teams messages once they are enabled. They don't support attachments, so sending, forwarding, and drafting all reject a message that has one. The tools are also subject to per-user limits, which apply to writes, sends, and recipients.